The follow-up cadence in the `/draft-response` skill of Anthropic's customer-support plugin is a table of how soon to contact a customer again. For an unanswered question, it sets a follow-up at 2-3 business days. For an open support issue, the timing depends on severity: a critical issue gets daily follow-up until it is resolved, while a standard issue is followed up every 2-3 days.